An organization's value for a Claude Code setting can act as a ceiling when a managed mod enforces it, and this includes `cleanupPeriodDays`, which the retention sweep relies on. The ability came with Claude Code 2.1.304 on October 19, 2026. That release gave one kind of mod hook every settings layer as input and let it rewrite the merged result. The hook in question is `settings.read`.